**Architecture Decision Record: Cloud Platform for a Proposal-Writing Agent**

**Context.** Our proposal templates are written as Agent Skills, which are bundles of instructions and optional scripts that Claude applies when a request calls for them. They live in a GitHub repository, and we would like the agent to load them from there. We have accounts on AWS, Google Cloud and Microsoft Foundry.

**What the requirement implies.** Claude Platform exposes Skills through two APIs. The Messages API expects each Skill's `type` and `skill_id` in `container.skills`, together with the code execution tool. Managed Agents accepts Skills in the agent's `skills` array, or loads them from a GitHub repository mounted on the session. Repository loading is the Managed Agents route, so we need a platform where Managed Agents supports Skills.

**Options.**

| Platform | Messages API | Managed Agents |
| --- | --- | --- |
| Claude Platform on AWS | Available, all models | Available, all models |
| Claude Models on Google Cloud (Anthropic managed) | Available, all models | Available, all models |
| Microsoft Foundry | Available, all models, with limits | Not listed |

The AWS and Google Cloud rows match what the Claude API itself offers. Foundry's limits are that only Hosted on Anthropic deployments qualify, and that the skill version download endpoint, `GET /v1/skills/{skill_id}/versions/{version}/content`, is unsupported.

**Decision.** Use Managed Agents on Claude Platform on AWS and mount the template repository on each session. Claude Models on Google Cloud (Anthropic managed) satisfies the requirement equally; AWS won because the team already operates there.

**Consequence.** A later move to Foundry would mean reworking the integration around the Messages API and `container.skills`.